Finding the root cause of an AI agent's failure and evaluating the agent in a structured way are two jobs that one Claude Code plugin addresses. For the first job it offers trace analysis and debugging. For the second it offers evaluation with built-in scorers as well as custom scorers. The Claude marketplace listing presents both as key capabilities of MLflow Skills, which needs MLflow 3.8+.